**Q: What's the standard structure for the code that handles my own tools with the Claude API? Specifically, what goes in the follow-up request?**

For client-executed tools, which your application runs, use a `while` loop keyed on `stop_reason`:

1. Send a request with your `tools` array and the user message.
2. Claude replies with `stop_reason: "tool_use"` and one or more `tool_use` blocks.
3. Run every requested tool and format the outputs as `tool_result` blocks.
4. Send a new request with three parts: the original messages, the assistant's response, and a user message containing the `tool_result` blocks.
5. Return to step 2 for as long as `stop_reason == "tool_use"`.

A single response can hold several `tool_use` blocks, so step 3 should process each of them.